A hotel's front-desk assistant needs a detailed procedure for handling PDF invoices, yet most guests ask about parking or breakfast. The developer has written keyword checks that splice the procedure into the prompt when "invoice" appears.

Agent Skills handle that timing. A Skill is a directory whose `SKILL.md` starts with YAML frontmatter holding a `name` and `description`, followed by a body of instructions. With a supported model such as `claude-haiku-5-5`, the metadata is in the system prompt from startup. When a request matches the description, Claude reads `SKILL.md` from the filesystem using bash, and only then does the body enter the context window. A parking question leaves it unread.

The description drives the match, so it must state both what the Skill does and when to use it. Messages API requests list the Skill's `type` and `skill_id` in `container.skills` and include the code execution tool.